Every user in a Claude Console organization is affected when that organization is removed, so those users should hear about it in advance. The Console Admin should also be certain of exactly which organization is the one to remove. Notifying users and confirming the specific organization are both preparation steps that come before deleting an organization in Claude Console.